Sailors ask a spoken assistant on their boat when the tide turns. The app, built on the Claude API, first calls a tide-table tool and then answers aloud. Its developer stops the timer when anything arrives from Claude, so the logs look fast while sailors report long silences.

The timer is stopping on the tool call. In general, time to first output (TTFT) runs until the first text or tool call appears, after any thinking, so a tool call normally ends the measurement. Voice is the exception in the `/claude-api latency-optimize` workflow: a tool call isn't speech, and the listener hears nothing when one is issued. For this assistant the clock should keep running through the tide lookup and stop only at the first text. In a text chat that streams on a screen, the general definition would apply and the tool call would count.